analyzing-financial-statements is a custom skill in Anthropic's claude-cookbooks GitHub repository, defined at `skills/custom_skills/analyzing-financial-statements/SKILL.md`. A skill is a package of instructions, executable code and resources that gives Claude a specialized capability. This one carries the title "Financial Ratio Calculator Skill". It calculates key financial ratios and metrics from financial statement data for investment analysis, with the aim of evaluating a company's performance, profitability, liquidity and valuation.